A developer building a subtitle tool on the Claude API wants generation to end when a certain marker shows up, whether that happens after 30 tokens or 900. So far he has been guessing a length limit for each request and trimming the leftover text in his own code.

Stop sequences fit this need. They are the content-aware complement to `max_tokens`. The `max_tokens` parameter ends a response at a token count regardless of what it says, whereas a stop sequence ends generation when a string that he specifies appears in the output. He passes the string in the `stop_sequences` list, tells Claude in the prompt when to write it, and keeps `max_tokens` as a ceiling. In Anthropic's Python SDK, with `MODEL`, `system` and `messages` set to his own values:

```python
r = client.messages.create(
    model=MODEL,
    max_tokens=4096,
    stop_sequences=["<END_SUBTITLES>"],
    system=system,
    messages=messages,
)
```